**Q: If two TRES Finance rollup rules could grab the same sub-transaction, I gather it's not a disaster and the same rule wins every time. Have I got that right?**

Yes. Two rules on the same wallet, asset key, platform and direction with non-disjoint filters can claim the same sub-transactions. The `tres-rollup-rules` skill in the TRES Finance plugin for Claude Code says this is not fatal: the engine processes rules deterministically by id (primary key), so a shared sub-transaction is always claimed by the same rule.

The skill still prefers non-overlapping rules, but it treats overlap as a note in the report rather than a blocker. It adjusts rules only if the user prefers cleaner separation, and it doesn't drop a candidate on overlap alone.